**Are Managed Agents webhooks covered by zero data retention?**

*Webhook payloads carry an event type and ID instead of the full object, so I figured the feature qualifies for ZDR. Am I right?*

No. You're correct that webhook events return the `type` and `id` and leave you to fetch the object, but the feature's status for zero data retention (ZDR) is still "not eligible." Claude Managed Agents, which is in beta, is not eligible for ZDR, and that includes webhooks. One exception exists: self-hosted Managed Agents under Legacy ZDR. Both parts of that exception matter, since it names self-hosted Managed Agents and Legacy ZDR together. Sessions are stateful resources, and their transcripts persist until you delete them.